An operations lead at an online bookshop keeps an inventory of every tool the team adds to Claude, and for each one he records what it contains and which outside address it talks to. The team's advertising specialist has asked for Microsoft Ads by Markifact, a Claude marketplace plugin for working with Microsoft Ads (Bing Ads). The "What's included" part of its marketplace listing gives him three entries. The first is a connector named Markifact, which connects to api.markifact.com. The other two are components named `getting-started` and `microsoft-ads`. His inventory line for the plugin would therefore list one connector with the host api.markifact.com and two components under those exact names.